Only Claude's words should appear on the console of a text-adventure game written in Java, yet its creator is holding a whole response object and has considered cutting the reply out of it with a regular expression.

The Anthropic Java SDK exposes the reply directly. A `Message` holds its output as content blocks, the individual pieces returned by `message.content()`. Each block has a `text()` method whose result is optional, so `ifPresent` runs the print step only when a text block is there. Calling `text()` on that text block yields the words themselves.

```java
Message message = client.messages().create(params);

message.content().forEach(contentBlock ->
    contentBlock.text().ifPresent(textBlock -> IO.println(textBlock.text())));
```

Here `client` is an `AnthropicClient` and `params` is a `MessageCreateParams`. The `IO.println()` call follows the JDK 25 style; on an earlier JDK, back to Java 8, the game uses `System.out.println(...)` instead.